A pending content scan can hold back a Git-synced update to an organization-owned plugin, and in the meantime members stay on the version they already have. Anthropic reported this behavior on December 18, 2026, with a gradual rollout across organizations. Consider a script that announces a release to colleagues as soon as a newer version exists: it could speak too early. Plugins API code of that kind needs updating to distinguish the newest version from the served version.